**Does Claude usage count toward our Google Cloud spend commitment?**

*We have committed spend with Google Cloud. Since Anthropic operates Claude Models on Google Cloud (Anthropic managed), I assumed that money sits outside the commitment. Is that right?*

It isn't. If you have a Google Cloud spend commitment, your usage of Claude Models on Google Cloud (Anthropic managed) counts toward it the same way your other Google Cloud Marketplace purchases do.

Anthropic runs the API and meters your usage, but billing goes through Google Cloud Marketplace. You subscribe through the Marketplace listing, Anthropic reports usage to Google Cloud, and the charges land on your Google Cloud bill. To work out the effect on your commitment, apply the treatment that your other Marketplace purchases already get.